# How to write an audit log line from a `ResultMessage`

These steps use the Python Agent SDK (`claude-agent-sdk`), where the `ResultMessage` dataclass is the final message carrying cost and usage information.

**1. Log the guaranteed fields directly.** `subtype`, `duration_ms`, `duration_api_ms`, `is_error`, `num_turns` and `session_id` are always there.

**2. Allow for `None` everywhere else.** That covers `stop_reason`, `total_cost_usd`, `usage`, `result`, `structured_output`, `model_usage`, `permission_denials`, `deferred_tool_use`, `errors`, `api_error_status`, `uuid`, `terminal_reason` and `origin`.

**3. Record how each model was priced.** `model_usage` maps model names to per-model usage dicts, and three optional keys in those dicts explain the cost estimate:

- `canonicalModel` is the ID that the pricing lookup used. It can differ from the entry's key, which may be an alias or a provider-specific ID.
- `provider` is the API provider that served the model, for example `firstParty`, `bedrock`, `vertex`, `foundry`, `anthropicAws`, `mantle` or `gateway`.
- `costBasis` names the price table applied to that model's latest request: `list` for list price, `managed` for a `modelPricing` table, or `unknown` if neither matched the model ID. It requires Claude Code v2.1.246 or later and is not declared on the `ModelUsage` TypedDict.

None of the three is always present, so read them with `.get()`.

```python
def log_record(message):
    return {
        "session_id": message.session_id,
        "subtype": message.subtype,
        "is_error": message.is_error,
        "num_turns": message.num_turns,
        "duration_ms": message.duration_ms,
        "total_cost_usd": message.total_cost_usd,
        "models": {
            name: {
                "canonical": u.get("canonicalModel"),
                "provider": u.get("provider"),
                "basis": u.get("costBasis"),
            }
            for name, u in (message.model_usage or {}).items()
        },
    }
```

**4. Label per-model figures as estimates.** `model_usage` includes the main loop, subagents and internal calls such as compaction, but it excludes some helper calls, such as token-counting requests, and it is not authoritative billing.